Switching a Claude API application to a smaller model can leave the task finishing later, and adding a prefetch can push back the first token. Only measurement exposes outcomes like these. The reason is that the task-time equation, which sums calls × time to first token, output tokens ÷ output speed and everything else, is a first-order approximation that ranks what to try without delivering a verdict.